A certificate authority (CA) or server certificate supplied by the organization affects how a Claude Enterprise MCP tunnel install is pointed at the correct tunnel after a wrong domain or ID. An Owner looks for the CA on the correct tunnel's page. If it isn't there, the Owner adds it. If it's revoked there, it must not be added: replace the revoked CA, and use the old fingerprint when revoking the unused credentials. Deploying the correct value comes next.